**Q: I just installed Claude Code. Do I simply tell it what to build and let it go?**

That is how most people start, and it tends to cost time later. When you jump straight to asking Claude to write code, you end up course-correcting more once the code exists. The recommended way to work with Claude Code is a four-step workflow: Explore, Plan, Code, and Commit. Have Claude look through the project first, settle on a plan of action next, move to writing code only after that, and finish by reviewing and pushing the result. If you adopt a single habit for Claude Code, this sequence is the one to pick.